Transcribed dictation text and privacy settings

Transcribed text is the written result of dictation, the Claude mobile apps feature for speaking a prompt. For users of consumer products such as Claude Free, Pro and Max, its use depends on a choice that the user makes. If the user has allowed Anthropic to use their chats or coding sessions to improve Claude, the transcribed text may be used in accordance with that user's privacy settings. The voice itself is not used for training models.